**Server-held history still needs cache breakpoints**

Because the Claude API keeps a message thread's history on the server (a beta feature), it is easy to assume that the prompt is cached too. It isn't: prompt caching works as it does without a thread, and the developer decides where breakpoints go. A simple way to get cache reads for past turns and a cache write for the newest one is a single request-level setting, which the API applies to the last block in `messages` that can be cached. That setting is the top-level `cache_control`, a fixed field that must have the same value on every request of the thread.